**Quick reference please: endpoints for inviting people, changing roles and removing members, org and workspace level.**

All of these Admin API paths follow `https://api.anthropic.com/v1/organizations`:

```
POST   /invites                                        invite someone
POST   /users/{user_id}                                change a member's role
DELETE /users/{user_id}                                remove a member
POST   /workspaces/{workspace_id}/members              add a workspace member
POST   /workspaces/{workspace_id}/members/{user_id}    change a workspace member's role
DELETE /workspaces/{workspace_id}/members/{user_id}    remove a workspace member
```

On the two paths that end in `{user_id}`, the method decides the action: `POST` changes the role and `DELETE` removes the member. Each request changes who has access to a Claude Console organization, which makes it a sensitive action. By default, send it with an access token that has the `org:admin` scope, not with an API key.